**Reference card: model support for programmatic tool calling, family by family**

Each row below is a group of Claude models, and each column is a platform on which the Messages API offers programmatic tool calling (Claude calling your tools from code in a code execution container). "Google Cloud" stands for Claude Models on Google Cloud (Anthropic managed), "Foundry" for Microsoft Foundry (hosted on Anthropic), and "AWS" for Claude Platform on AWS.

| Models | Claude API | Google Cloud and Foundry | AWS |
| --- | --- | --- | --- |
| Claude Fable 5.2, 5.1, 5 | Yes | Yes | Yes |
| Claude Mythos 5.2, 5.1, 5 | Yes | Yes | Not listed |
| Claude Mythos Preview | Yes | Not listed | Not listed |
| Claude Opus 5.6, 5.5, 5 | Yes | Yes | Yes |
| Claude Opus 4.8, 4.7, 4.6, 4.5 | Yes | Yes | Yes |
| Claude Sonnet 5.6, 5.5, 5, 4.6 | Yes | Yes | Yes |
| Claude Haiku 5.5 | Yes | Yes | Yes |
| Total models | 19 | 18 | 15 |

**Reading the columns.** The Claude API has the longest list: three Fable models, four Mythos models, seven Opus models, four Sonnet models and Claude Haiku 5.5. Google Cloud and Foundry share a list that holds all of those except Claude Mythos Preview. AWS carries the fifteen Fable, Opus, Sonnet and Haiku entries and has no Mythos model at all.

**Reading the rows.** Only the Mythos rows change from one platform to the next. A developer who wants Claude Mythos 5.1 with programmatic tool calling can pick the Claude API, Google Cloud or Foundry, and the same holds for Claude Mythos 5.2 and Mythos 5.

All entries require the code execution tool at `code_execution_20260120` or later.